Data Accuracy is the first group in the Final Quality Checklist, the pre-delivery list of the pitch-deck skill in Anthropic's anthropics/financial-services repository. It has five checks for a populated investment banking deck. All figures match the original source documents. Calculated values are verified against the formulas in `calculation-standards.md`. Years and time periods are correct. Company and competitor names are spelled correctly. The same figures are identical across all slides where they appear.